A data engineer at an agency gets a new client every few weeks. Each one needs its own data environment, and the account teams now want AI models to work on that data too. He is looking for a company that has handled both jobs on one platform.

Power Digital, a marketing agency, does so on Snowflake, according to Anthropic's article of September 23, 2026. Snowflake lets Power Digital set up secure data environments for each client quickly. For the AI work, the agency uses Snowflake Cortex AI to run models like Claude directly on that data, within the existing governance framework. The model is run where the client data is already kept, under the rules already in place. For the engineer, the pattern has two parts: an environment per client on Snowflake, then Cortex AI to run Claude on it.